Jamal, chief operating officer of an after-school network, is writing AI use into job descriptions. Claude has been optional until now, and he wonders who will help staff once it becomes an expected part of the work.

The Claude for nonprofits admin guide answers this in Expansion, its final rollout phase, which covers advanced use cases and impact. It ties sustainable adoption to building internal expertise. When AI shifts from optional to embedded in role expectations, the champions an organization has trained become its peer support network, and that network scales organizational impact.

For Jamal, the helpers are his own trained champions. The guide's recommended route to that expertise is running internal train the trainer programs, with the self-paced Claude train the trainer course as a resource. Staff can then turn to knowledgeable peers for support.